Tomasz, a doctoral student, suspects that a bound in his write-up is heavier than it needs to be, but he cannot say how to test the suspicion. A test appears in the math-olympiad skill's presentation guide, part of Anthropic's claude-plugins-official GitHub repository, under the label "overkill constructions". The tell is that the bound being proved is parametrically stronger than what the next line consumes. So Tomasz should read the line after his bound and compare what it uses with what he established. The remedy in the guide is to weaken the bound until it is tight. The guide's prompt for the presentation agent gives the motive: if a double exponential works but a linear function also works, the linear one should be used, since readers will wonder what the double exponential is hiding.